**Q: Writing a Mod for Claude Code. Can my model calls pass messages and tools, or pick up an existing conversation without starting cold?**

Both became possible in Claude Code 2.1.339, released December 7, 2026. For Mods, that version added messages, tools and a `from` option to two calls, `$.model.complete` and `$.model.stream`. The `from` option is the one for picking up where a conversation left off: it continues a conversation from its cached prefix. The additions were made to both calls, so they are available whichever of the two your Mod uses.